**Q: I clicked Delist plugin for my listing in Anthropic's directory, but I can't tell whether anything happened. Where do I check?**

Look at the same menu you used. In the developer portal at claude.ai/directory/manage, open the plugin from **Submissions** and open the menu in the page header. While your request to delist is pending, that menu shows **Delist requested**.

**Delist plugin** asks the directory to stop listing a live plugin, and the change can take time to reach every Claude app. Seeing the plugin in an app shortly after you made the request doesn't mean the click failed.